**When `networkPolicy` edits take effect on a Kubernetes MCP tunnel**

`networkPolicy` edits, the egress policy among them, take effect immediately on the pods that a Claude Enterprise MCP tunnel already has running on Kubernetes. They don't wait for new pods to replace old ones. As a result, an incorrect egress rule severs those pods' connections earlier than any rollout check, such as `kubectl -n mcp-tunnel rollout status deployment/mcp-tunnel`, comes into play. Inspect an edit of this kind before you deploy it.